Elena's insurance-software team uses Claude Platform on AWS. She found a job-lookup command that points at `api.anthropic.com` with a bearer key, but what she has are AWS credentials.

On Claude Platform on AWS, the beta Get Work Item endpoint, which fetches one unit of work in a self-hosted environment, takes that platform's credentials and a regional host:

```bash
curl https://aws-external-anthropic.$AWS_REGION.api.aws/v1/environments/$ENVIRONMENT_ID/work/$WORK_ID \
    -H 'anthropic-version: 2026-10-21' \
    -H 'anthropic-beta: managed-agents-2026-04-01' \
    --aws-sigv4 "aws:amz:$AWS_REGION:aws-external-anthropic" \
    --user "$AWS_ACCESS_KEY_ID:$AWS_SECRET_ACCESS_KEY" \
    -H "x-amz-security-token: $AWS_SESSION_TOKEN" \
    -H "anthropic-workspace-id: $ANTHROPIC_AWS_WORKSPACE_ID"
```

The `--aws-sigv4` and `--user` options sign the request with her access key ID and secret access key. The session token travels in `x-amz-security-token`, and `anthropic-workspace-id` names the workspace. Her region appears twice, once in the host and once in the signing string.